Reusing a request template from a live Claude integration in a bulk job takes some cleanup. If the template turns on `stream`, drop it. If it sets `speed` or `fallbacks`, remove those as well, and if it sends `max_tokens` as 0, change that value. These four settings are off limits for any request submitted to the Message Batches API, the Claude Platform feature that processes Messages API requests asynchronously at 50% of standard prices.